A developer who wants a Claude Mythos model to drive a browser through the Messages API on Amazon Bedrock (bedrock-runtime) has two versions to choose from: Claude Mythos 5.2 or Claude Mythos 5.1. Both are on that platform's list for the browser use tool, the toolset through which Claude clicks, navigates, and reads pages in the developer's own browser. The version missing from that list is Claude Mythos 5.